**Could you walk me through how Claude Code would approach a dashboard that falls apart on tablets?**

Anthropic's article "Build responsive web layouts" (October 10, 2025) illustrated this with an example product dashboard that breaks on tablet viewports. Navigation overlaps the content, cards don't reflow properly, and the sidebar pushes the main content off-screen. Claude Code's workflow in that example had four steps:

1. **Audit existing layouts**, finding the styles that cause overflow.
2. **Implement targeted fixes** in the CSS.
3. **Verify the fixes work** at specific viewport sizes.
4. **Test across viewport ranges** with a generated test suite meant to prevent future regressions.

The sequence runs from investigation to repair to testing, and the article offered it as an illustrative scenario.